**Q: How does the Zoom plugin's example save a meeting's video to disk in Node?**

It streams the download into a file. The Recording & Transcription guide in the partner-built Zoom plugin, in Anthropic's knowledge-work-plugins repository, selects entries of `recording_files` whose `file_type` is `MP4` and passes each one to this function:

```javascript
async function downloadRecording(file, meetingUuid) {
  const downloadUrl = file.download_url;

  const response = await axios({
    method: 'GET',
    url: downloadUrl,
    headers: {
      'Authorization': `Bearer ${accessToken}`
    },
    responseType: 'stream'
  });

  const writer = fs.createWriteStream(`recordings/${meetingUuid}.mp4`);
  response.data.pipe(writer);

  return new Promise((resolve, reject) => {
    writer.on('finish', resolve);
    writer.on('error', reject);
  });
}
```

Axios requests `file.download_url` with `responseType: 'stream'`, and `response.data` is piped into a writer made by `fs.createWriteStream`. The returned promise resolves on the writer's `finish` event and rejects on its `error` event.